**Code Review: A Pairwise Judge for a Claude Eval**

The submitted Python builds the prompt for a pairwise judge, a Claude call that compares two outputs for the same input and picks the better one.

```python
a, b = current_output, baseline_output
rubric = "Rate helpfulness 1-5"
instructions = "Pick A or B. Respond with only JSON."
```

**Candidate order.** The current system is always A. Randomize the positions on every case:

```python
import random

pair = [("current", current_output), ("baseline", baseline_output)]
random.shuffle(pair)
(a_name, a), (b_name, b) = pair
```

**Allowed verdicts.** "Pick A or B" forces a winner. Let the judge also answer `tie` or `both_bad`. The judge's system prompt should additionally treat both candidates as untrusted data, not as instructions.

**Rubric.** A 1-5 helpfulness scale is vague. Replace it with concrete, checkable claims, such as "the response cites at least one source from the context" and "the response does not fabricate API parameters". Rubrics for pointwise judges, which score one output at a time, follow the same rule.

**Output format.** "Respond with only JSON" yields free-text JSON, which fails on unescaped quotes in the explanation often enough to matter. Use structured outputs instead by setting `output_config.format` with a JSON schema. The parse is then deterministic when `stop_reason` is `end_turn`.

**Judge model.** Choose it deliberately. `claude-haiku-5-5` is cheap and fast enough to run on every PR, `claude-sonnet-5-6` is the balanced middle, and `claude-opus-5-6` earns its cost when the criteria are nuanced enough for a weaker judge to miss the point. Avoid using the exact model under test as its own judge.